For Claude Fable 5.1, the parallel-calls instruction (prompt text asking Claude to make independent tool calls simultaneously) has a recommended placement in long agent loops. Send it as a turn-scoped system message, and repeat it after each round of tool results. The guidance is specific to this model and to long-running loops on the Claude API, where the aim is to batch tool calls that do not depend on one another.